Someone at a piano-lesson marketplace archived a vault during spring cleaning, and the agent that sends teachers a weekly availability summary has been quiet since. The developer wants to know why it stopped without combing through logs.

The job is a scheduled deployment in Claude Managed Agents (beta), which starts sessions on a cron schedule. When a trigger meets an unrecoverable session-creation error, it records a failed deployment run and pauses the deployment. An archived vault or environment does this, as does an archived subagent that the agent references, which shows up as `agent_archived_error`. The quickest diagnosis is the deployment's `paused_reason.error.type`, a mirror of the failed run's `error.type`. The failed run carries a message as well, which Python can print:

```python
for run in client.beta.deployment_runs.list(
    deployment_id=deployment.id,
    has_error=True,
):
    print(run.created_at, run.error.type, run.error.message)
```